Kwame publishes a real estate viewing app on the Play Store, with Zoom built in. His customers own a mix of phone types, and he dislikes making each of them download code meant for processors they don't have.

The SDK Size Optimization guide in the Zoom plugin, from Anthropic's `knowledge-work-plugins` GitHub repository, lists the Android App Bundle (AAB) among Zoom-recommended methods for Play Store distribution. With an App Bundle, Google Play automatically generates device-specific APKs, the install packages that phones receive. Each user downloads only the CPU architecture matching their device, which reduces download size.

The guide shows this Gradle configuration:

```gradle
android {
    bundle {
        abi {
            enableSplit = true
        }
    }
}
```

The guide gives no fixed megabyte figure for this method and describes the expected saving as automatic per device.